# One webinar, event by event, in the Zoom Meeting Web SDK

This timeline follows an illustrative webinar through the events listed in the Meeting SDK webinars reference of the Zoom plugin, a partner-built Claude plugin in `anthropics/knowledge-work-plugins`. Each event is handled with `client.on(...)` on the SDK client. After the webinar goes live, the order shown is only an example.

**Before the start.** The host chooses to run a practice session, which hosts can hold before a webinar begins. Attendees cannot join yet. The app learns this from `meeting-status-changed`, whose `payload.status` equals `'practice'`.

**Going live.** A `payload.status` of `'webinar'` on the same event means that the webinar is live.

```javascript
client.on('meeting-status-changed', (payload) => {
  if (payload.status === 'practice') {
    console.log('In practice session - attendees cannot join yet');
  } else if (payload.status === 'webinar') {
    console.log('Webinar is live');
  }
});
```

**The audience size changes.** When the attendee count is updated, `webinar-attendee-status` fires, and the count is in `payload.attendeeCount`.

**A poll runs.** The `poll-started` event arrives with the poll in `payload.poll`. The `poll-ended` event marks its close.

**Chat rules shift.** A change to chat permissions raises `webinar-allow-attendee-chat`.

**An attendee is invited to the panel.** The `webinar-invite` event signals that an attendee has been invited to become a panelist.

**That panelist returns to the audience.** Demotion from panelist to attendee is reported by `webinar-depromote`. The event name is spelled with "depromote", not "demote".